**The four fixed credential fields**

`client_id`, `token_endpoint`, `secret_name` and `mcp_server_url` keep the values they were given at creation for the life of a credential in a Claude Managed Agents (beta) vault, the service's credential store. An update cannot alter them. The way to get a different value is to archive the credential, which purges its secret, and create a new one. Other parts are more flexible: the secret value and `display_name` can both be updated on the existing credential.